"Just tell me the number for this quarter," says Tom, who repairs bicycles out of a rented garage and wants to set money aside before a payment comes due.

In Anthropic's small-business plugin, the tax-season-organizer skill tells Claude not to hand over a bare figure such as "Your Q2 estimated payment is USD 6,500." A dollar amount without any context is listed as a bad pattern. The figure should arrive with its assumptions, as in the skill's sample wording:

> "Based on 22% federal bracket, sole proprietor structure, and no prior-year safe harbor data: **Q2 payment ≈ USD 6,500**. State taxes not included. QBI deduction not applied. Review with your accountant."

Tom therefore gets the bracket, the assumed business structure, whether prior-year safe harbor data was available, what was left out, and a reminder to check it with his accountant.